**Where a Claude dream puts its reorganized memory**

Leaving the original memory store untouched is the default for a dream, the asynchronous reorganization job in the Claude Dreams API (research preview): its output lands in a new, separate memory store. If you want the reorganized version written into the same store the dream read from, which changes that input store, choose the value `update_existing`. The setting that takes this value is `output_behavior`.